A real estate assistant shows "waiting for lookup" forever after a buyer asks about a neighborhood. Its code assumes that any reply involving a tool ends with `stop_reason` `"tool_use"`, so a reply that searched the web never counts as finished.

A streamed web search ends differently. In Anthropic's example on Claude Opus 5.6, the search call, the search results and the final answer all sit in one response, between one `message_start` event and one `message_stop` event. The `message_delta` event carries this `delta`:

```json
{"stop_reason":"end_turn","stop_sequence":null}
```

The example for a custom `get_weather` tool on Claude Opus 5 closes after the tool call instead:

```json
{"stop_reason":"tool_use","stop_sequence":null}
```

The assistant should read `stop_reason` from `message_delta` and branch on it. For the web search stream shown, the value is `"end_turn"`, and the buyer's answer is already in the text blocks received.